**Our script fetches every deployment once a minute just to spot state changes, which feels wasteful. Any push alternative?**

Webhooks cover it. Every lifecycle change on a Claude Managed Agents scheduled deployment (the beta feature that runs an agent on a cron schedule) emits a webhook event, so your application can react when a deployment is paused, unpaused or archived without running that polling loop. These events are listed under **Deployment events** among the supported webhook event types. The outcome of each scheduled run is delivered by webhook as well, and those events have their own list, **Deployment run events**.